**Workspace scoping of vaults**

Workspace scope defines the boundary of a vault, which is where Claude Managed Agents (beta) stores credentials. Each vault belongs to an API workspace. Within it, anyone whose role is developer or higher may do three things: create vaults, read them, and attach them to sessions. Read access covers metadata alone, since secrets are write-only and never come back in a read.